**Denying Bash while keeping PowerShell**

In Claude Code on Windows with Git Bash installed, a Bash deny rule normally switches the PowerShell tool (in preview) off too. Two methods prevent that. One is to set `CLAUDE_CODE_USE_POWERSHELL_TOOL=1`, either as an environment variable or inside the `env` block of a settings file. The other is to give a settings file a scoped rule for PowerShell itself. Commands sent through PowerShell are not checked against the Bash rule, so blocking pushes there takes a deny rule of its own, `PowerShell(git push *)`.